Calendly's Claude marketplace listing names three tools that concern the availability of an Event Type:

```
event_types-list_event_type_available_times
event_types-list_event_type_availability_schedule
event_types-update_event_type_availability_schedule
```

Two of them are list actions, one for available times and one for the availability schedule, and the third updates that schedule. They share the `event_types-` prefix with the listing's other Event Type tools. The listing's description says Calendly in Claude lets users adjust availability through simple conversations.